**I handle payables for several vendors, and this worries me: if I tell Claude to pay bills through the Melio plugin, the money goes out right then, doesn't it?**

No. With the Melio plugin for Claude, Claude's part is to prepare each payment. You then review and confirm it in Melio, and no money moves until you have done so. Within that limit, you can line up a single payment or pay several bills at once, including bills owed to different vendors. The listing's wording covers each payment: "Claude prepares each payment for you, and you review and confirm it in Melio before any money moves."